An in-flight event, in Claude Managed Agents (beta) live previews, is one whose model request was already running when a stream connection opened. Such a connection receives no `event_delta` fragments (incremental assistant text) for it, even with previews requested, because previews are not replayed on reconnect. After a dropped stream, use the consolidation pattern: reopen the stream, fetch history from `GET /v1/sessions/{id}/events`, and dedupe by event ID. The history fetch returns any buffered events emitted during the gap, while the missed deltas cannot be re-requested.